**Design note: choosing a lifetime for uploaded files (Claude Files API, C# SDK)**

A file uploaded to the Claude Files API can be given an expiry, and the time to decide on it is the upload call. In the Anthropic C# SDK (12.41.0 or later, using `client.Files` with no beta header), the setting is `ExpiresInSeconds` on `FileUploadParams`.

*Allowed values.* The property takes a whole number of seconds. The minimum is 3,600, which is one hour, and the maximum is 7,776,000, which is 90 days. The count begins at the upload.

*Permanence.* Once the file is uploaded, its expiry is fixed and can't be changed. A design that plans to start with a short lifetime and extend it when a job runs long will not work.

*Consequence of a value that is too short.* Any message that references an expired file fails. Suppose a service uploads a report in the morning and lets users ask questions about it all day. With `ExpiresInSeconds = 3600`, messages sent two hours after the upload would fail, whereas 86400 covers a full 24 hours:

```csharp
FileMetadata temporary = await client.Files.Upload(new FileUploadParams
{
    File = new BinaryContent
    {
        Stream = File.OpenRead("doc.pdf"),
        FileName = "doc.pdf",
        ContentType = new("application/pdf"),
    },
    ExpiresInSeconds = 86400,
});
```

*What expiry doesn't promise.* It isn't a guaranteed-deletion control. Before relying on it for data handling, read the File expiration topic in the Claude Platform Files documentation.